# Incident review: a new Slack channel with none of its Claude Tag settings

**Summary.** A provisioning script called Set Up Slack Channel in the Claude Tag API (beta, header `experimental-claude-tag-2026-10-21`, Claude Enterprise organizations only). The request was refused, yet the channel turned out to be set up, without the intended model.

**What was sent.** The `settings` object held `model` set to `opus` and about 9,000 characters of `instructions`, the standing guidance that Claude reads in every session.

**Cause.** Instructions accept at most 8,192 characters once leading and trailing white space is trimmed, so that value was refused. When the API refuses any value in `settings`, it stores no setting from that request, which is why the valid `model` was dropped too. The setup itself isn't undone: a channel that the request set up stays set up.

**Why it was missed.** The script later read the channel and checked only that a `model` key existed. That check can't fail, because a response always holds all six settings: `enabled`, `instructions`, `model`, `environment_id`, `guest_policy` and `reply_mode`. Only in requests is each one optional.

**Repair.** The team shortened the text and sent both values with Update Slack Channel:

```json
{
  "settings": {
    "model": "opus",
    "instructions": "Answer release questions and link to the changelog."
  }
}
```

**Follow-up actions.**

- Measure the trimmed length of instructions before sending them.
- Compare values in responses instead of testing for keys.
- After a refused setup, check whether the channel is set up before deciding the next call.
- Remember the difference between the calls: Set Up Slack Channel accepts `settings` optionally, while Update Slack Channel and Update Slack Workspace require it.